**Q: I've got an asset in Zoom Contact Center that I'd like to copy instead of rebuilding. Is there a call for that? And while I'm at it, which one clears items out of an asset?**

A: Both calls exist under the Asset Library tag of the Zoom Contact Center API, as listed in the Contact Center reference of the Zoom plugin for Claude. To copy an asset, send a POST to its `duplicate` path, which is the `duplicateAnAsset` operation. To delete asset items, send a DELETE to its `items` path, which is the `Deleteassetitems` operation.

```
POST   /contact_center/asset_library/assets/{assetId}/duplicate  duplicateAnAsset
DELETE /contact_center/asset_library/assets/{assetId}/items      Deleteassetitems
```

Deleting the asset itself is a separate operation, `deleteAnAsset`, which is a DELETE on `/contact_center/asset_library/assets/{assetId}` with no `/items` suffix.